**Who ran the Managed Agents hands-on session at Code w/ Claude 2026, and when was it on the schedule?**

Koki Yoshida of Anthropic led it. The session was titled "Ship your first Managed Agent", and the Code w/ Claude 2026 agenda listed it as a workshop in the 11:00 – 11:45 slot, a 45-minute block. Its subject was Anthropic's Managed Agents platform. Among that day's workshops, it came after "How we Claude Code" with Jason Schwartz (10:00 – 10:45) and before "Agents that remember" with Sam Jiang (12:00 – 12:45), both also led by Anthropic speakers.